Request size limits on the first-party Claude API fall into four levels, ranked here from largest to smallest. The Files API accepts up to 500 MB. The Message Batches API accepts up to 256 MB. Messages and Token Counting share a 128 MB maximum. The beta Sessions, Agents, and Environments APIs have the lowest ceiling, at 32 MB. A request over its endpoint's maximum is answered with HTTP status 413 and the error `request_too_large`. Cloud platforms that offer Claude set different limits.